**Our company provisioned loads of connectors on claude.ai, but when I open `/mcp` in Claude Code I only see the few I've used. Did the others fail to sync?**

They're most likely collapsed. Claude Code tucks claude.ai connectors that you have never signed in to behind a row labeled `Show unused connectors`, at the end of the claude.ai section of the `/mcp` panel. This keeps a long organization-provisioned list from filling the panel. Select that row and the connectors expand.

Any connector you signed in to before stays visible, even if it currently needs re-authentication, which explains why the ones you've used are already on screen.